# Troubleshooting: "Ask your IT team to fix the configured SSH program" with a per-user OpenSSH client

**Applies to:** Claude Desktop 4.4212.0 or later on Windows, where machine policy sets `sshClientPath` to a path that starts with `%LOCALAPPDATA%\`. Such a path names a per-user client, which is an OpenSSH program installed under each user's `AppData\Local` folder. It is meant only for devices with one user.

**Symptom:** An SSH remote session doesn't connect, and Claude Desktop shows the card "Ask your IT team to fix the configured SSH program".

**Causes:** Two kinds of problem produce this card.

- `sshTransport`, the setting that chooses the SSH client, is unset, `auto`, or `builtin`. A per-user path needs `system-openssh`.
- One of the per-user client's conditions isn't met. The conditions cover the client's version (OpenSSH 8.5 or later), where both settings come from, the unexpanded `REG_SZ` value in machine policy, the file's real location, and running Claude Desktop without administrator rights.

**Diagnosis:**

1. On the card, select **View details**.
2. Look for the `Claude needs:` line and read it first.
3. When the card has no `Claude needs:` line, go to the `ssh:` line and compare it with this table.

| What the `ssh:` line shows | Meaning | Next step |
|---|---|---|
| A path that contains `%LOCALAPPDATA%` | Claude Desktop rejected the `sshClientPath` value. | Open `ssh.log` in the logs directory and find the last line with `sshClientPath begins with`. It gives the cause. |
| A path without the variable | This user has no `.exe` file at that path. | Install the client for the user, or correct the path. |

If you change the path as part of the fix, have the user quit and reopen Claude Desktop, because a running app can keep using the old client.